The new look, a redesigned layout for Claude on the web and Claude Desktop, is in beta. Four plans are receiving it: Free, Pro, Max and Ultra. Because the rollout is gradual, an account on one of those plans may not have it yet. Team and Enterprise plans are excluded, and the new look isn't available on either of them.